**We aren't an AWS shop. Is bringing our own encryption key to Claude Platform limited to AWS KMS?**

No. A customer-managed encryption key (CMEK) on Claude Platform can live in AWS KMS, Google Cloud KMS, or Azure Key Vault. You tell the Admin API which service holds it through the `type` field of `provider_config`:

| Key service | `type` |
|---|---|
| AWS KMS | `"aws"` |
| Google Cloud KMS | `"gcp"` |
| Azure Key Vault | `"azure"` |

Whichever service you pick, make the key there first and keep the values its setup steps tell you to copy. Only then do you add it to Claude Platform as an external key, which in the Python SDK is `client.organization.external_keys.create(...)`.